**Why `$DD_API_KEY` may be a placeholder in @claude plugins**

A placeholder value in `$DD_API_KEY`, `$BQ_TOKEN`, `$ATLASSIAN_API_TOKEN` or a similar variable can be normal for an @claude (Claude Tag) plugin, since the only job of these environment variables is to keep a request well-formed. The credentials themselves are injected into outbound requests by the runtime. Because the runtime takes care of authentication in this way, no auth setup instructions are included in the plugins of Anthropic's claude-tag-plugins repository.